**`stream`, `SendStreaming`, `sendStreaming` and `sendStream`**

These four names are one operation on the Claude SDK helper for message threads, a beta (header `message-threads-2026-08-12`) that keeps a conversation on the server. Each one streams a turn, and a second accessor yields the finished response.

| SDK | Stream a turn | Finished response |
| --- | --- | --- |
| Python | `thread.stream(...)` | `stream.get_final_message()` |
| TypeScript | `thread.stream(...)` | `stream.finalMessage()` |
| Ruby | `thread.stream(...)` | `stream.accumulated_message` |
| C# | `thread.SendStreaming(...)` | `thread.LastMessage` |
| Go | `thread.SendStreaming(ctx, params)` | `thread.LastMessage()` |
| Java | `thread.sendStreaming(...)` | `thread.lastMessage()` |
| PHP | `$thread->sendStream(...)` | `$thread->lastMessage()` |

The C#, Go, Java and PHP accessors don't return a refused turn.